`isDesktopExtensionSignatureRequired` is a Claude Desktop device key, a setting that a device management tool installs on a computer. When it is `true`, members can't install an unsigned desktop extension (a local MCP server packaged as an `.mcpb` file), and they see "This extension isn't signed. Ask your administrator to allow it or install a signed version." The key affects installation only, so unsigned extensions that members already have keep working.